**Why Claude declines to approve some review-file changes**

A pull request that modifies a symlink, a submodule pointer, or a `.gitattributes` file gets no approval from Claude, whatever the Claude Approvals policy says. Other protected files, such as `CODEOWNERS` or the root `REVIEW.md`, can be approved, but only when at least one rule applies to the file. A catch-all rule with `paths: ["**"]` can serve. A single applying rule with a different verdict prevents approval, since all of them have to say `approves`.